**Thinking shows in plain chat but disappears in my tool workflow**

*Same Claude model, same app. Conversations include reasoning, but the tool-calling path often has none. What in tool use suppresses it?*

Two patterns can do it on the Claude API.

One is a forced call. When `tool_choice` is `any` or names a specific tool, the response starts with the call. Switch to `auto` and describe in the prompt when Claude should call the tool.

The other is changing the thinking setting during a tool loop. The API can drop thinking for that request and returns no error, so nothing flags it. Make such changes between turns only.

If neither applies, consider the more common cause: with adaptive thinking, Claude skips thinking on requests that it can answer directly.